While a student ponders her next message, a chess coach corrects an opening note in the Claude Console. The developer inspects the paused session's sandbox and finds the old text still on disk, although the agent's own latest edit was saved the moment it stopped replying.

Two different operations explain this in Claude Managed Agents (beta) self-hosted sandboxes. A regular memory store sync, which the worker runs after a tool call once the sync interval (15 seconds by default) has passed, works both ways: changed memories are written from the store to disk, and files the agent changed are uploaded.

When the session goes idle, an SDK worker (`EnvironmentWorker`) does something narrower. It uploads changed files immediately, but it downloads nothing and deletes nothing. Without further tool calls, nothing else syncs until the final sync, so the coach's correction waits.